**"Claude Tag is unavailable because Routines aren't enabled for your organization"**

The full reply reads: "Claude Tag is unavailable because Routines aren't enabled for your organization. Admins can manage Routines at claude.ai → Admin settings → Capabilities → Remote sessions." Routines is the reply's name for scheduled tasks. It means either that the organization's **Scheduled tasks** switch is off or that a restriction on the organization blocks Claude Tag. Anyone who mentions Claude in a Slack channel or sends it a direct message gets this reply, and Claude does no work.